**Q: I spotted a folder called `claude-501` in `/tmp` on my Mac. What made it, and does Claude Code actually need it?**

Claude Code made it. On macOS and Linux, Claude Code creates a private temp directory at startup named `claude-<uid>`, where the suffix is your user ID. It goes under the system temp directory, or under the location you set in the `CLAUDE_CODE_TMPDIR` environment variable if you override it.

A session won't start without it. If the directory can't be created, or something already at that path fails Claude Code's safety checks, Claude Code prints the failure to stderr and exits with code 1. Refusals include a path that is not a directory, is owned by another uid, or is not readable.